The head of a contracts team has finished configuring a Claude Project for NDA reviews and is tempted to send Monday's incoming agreements straight through it. His worry is that a small misjudgment, repeated every week, would spread across hundreds of reviews.

The check to run before going live uses work the team has already done. He picks 3-5 NDAs that were previously reviewed, runs them through the Project, and compares Claude's output with how his associates actually handled each one. He notes the places where Claude misses nuance or assigns the wrong severity level, then refines the Project's custom instructions to address them.

Because the associates' answers already exist, the gaps are visible side by side, and about ten minutes of calibration can prevent a long run of inconsistent reviews.